**Would switching from the local path to the remote path get me past this Forbidden error? I'm calling Claude's Compliance API with an admin key.**

Changing paths won't help, because the credential is the problem. An Admin API key (`sk-ant-admin01-...`) is accepted by neither session endpoint family. Calls to `/v1/compliance/apps/sessions/local` and calls to `/v1/compliance/apps/sessions/remote` both return 403 Forbidden when authenticated with one.

Authenticate with a Compliance Access Key that carries the `read:compliance_user_data` scope. It is the same key and scope that the Compliance API's chat, file, and project endpoints use, so an integration that already reads those has what it needs. The session endpoints are available only to Claude Enterprise organizations.